**Q: My worry is a frontend and backend that disagree about request shapes. Which part of the long-horizon demo's build plan deals with that?**

That is `api_contract`, which `BUILD_PLAN_TEMPLATE.md` in `anthropics/riv2025-long-horizon-coding-agent-demo` calls "the most important section for preventing contract mismatches." It defines the shared types and schemas that both frontend and backend use. The template asks for four things: the directory structure of the `shared/` package, schema definitions for each entity (fields, types, validation rules), request and response types for each API endpoint, and an endpoint route map giving method, path, request type and response type. Its example structure is:

```
shared/
  src/
    schemas/
      project.ts    - ProjectSchema, CreateProjectRequest, etc.
      issue.ts      - IssueSchema, CreateIssueRequest, etc.
    types.ts        - Re-exports all types
    index.ts        - Package entry point
```